**Easy prompts finish, hard prompts truncate, same limit**

*Odd pattern on the Claude API. With one fixed output limit, simple questions complete and tricky ones end mid-sentence, although the visible answers are about equally long. Why?*

Thinking, the reasoning Claude does before it answers, draws on the same allowance as the answer. `max_tokens` covers thinking and text together, so a limit that fits the answer alone is often too small once Claude thinks about a hard request.

Confirm it by reading `stop_reason` on a truncated response. The value `max_tokens` means that thinking plus text reached the limit. You can also read `usage.output_tokens_details.thinking_tokens` to see the share of output that went to thinking. If those hard requests needed the reasoning, raise `max_tokens`, and if they didn't, lower effort.